**When opening any path is a low risk**

Symlinks and device nodes gain an attacker little if the person who supplies the path is the same user the process runs as, since no privilege boundary lies between them. That reasoning moved one threat from unknown likelihood in a first draft to low impact and low likelihood in the refined version. The threat is T6, the unsanitized `argv[1]` path handling of the `canary` demo program, as assessed by claude-opus-4-7 through the Claude Agent SDK for Python in the Claude Cookbook's vulnerability detection agent recipe (April 22, 2026).